**Replaying history, I hit an idle event from an earlier turn. Do I exit?**

*My session on Claude Managed Agents (beta) has several turns, and my Python client reads them all at startup.*

Keep a flag that later events can flip back, and check it after the replay. Anthropic's reference custom tool loop (Python 3.11+, `anthropic` 2.19.0+) does it this way:

```python
case "session.status_idle":
    done = event.stop_reason.type != "requires_action"
    if done:
        calls.clear()
case "session.status_running" | "user.message" | "user.define_outcome":
    done = False
```

An idle event whose stop reason is `requires_action` leaves the turn open, and the loop goes on answering tool calls. Every other stop reason sets `done` and empties `calls`, the pending tool calls. Any of the three later events undoes `done`. Send your `user.message` before starting the loop, because it ends at once if the last turn in the history is over.